**Connector (Claude for Government)**

A connector in Claude for Government is a link between Claude and an external service, which can be the agency's own or a vendor's. That service runs a Model Context Protocol (MCP) server, a standard way for a service to publish a set of tools that Claude can call. Tenant administrators and organization owners add the server once, and Claude for Government then delivers it to whichever products they select. Through a connector, Claude Desktop and other Claude products can reach systems such as an internal search service or a ticketing tool.